**Got an idiomatic Streams version for turning every tool call in a Claude response into a result?**

With the Anthropic Java SDK's beta messages API, one pipeline over a `BetaMessage` named `response` does it:

```java
List<BetaContentBlockParam> toolResults = response.content().stream()
    .flatMap(contentBlock -> contentBlock.toolUse().stream())
    .map(toolUseBlock -> BetaContentBlockParam.ofToolResult(BetaToolResultBlockParam.builder()
        .toolUseId(toolUseBlock.id())
        .contentAsJson(callTool(toolUseBlock))
        .build()))
    .toList();
```

The `flatMap` step keeps only the tool calls. The `map` step runs each tool and builds a result carrying that call's ID. `callTool` is your own method, not part of the SDK. For a `GetWeather` tool class whose `execute()` returns a `Weather`:

```java
private static Object callTool(BetaToolUseBlock toolUseBlock) {
    if (!"get_weather".equals(toolUseBlock.name())) {
        throw new IllegalArgumentException("Unknown tool: " + toolUseBlock.name());
    }
    GetWeather tool = toolUseBlock.input(GetWeather.class);
    return tool != null ? tool.execute() : new Weather("unknown");
}
```

Pass the list to `addUserMessageOfContentBlockParams(toolResults)` after `addMessage(response)`.